# True or False: Five Claims About Agent Skills

Agent Skills are folders of instructions, scripts and resources that extend Claude, and a Messages API request names them in its `container` parameter. Each claim below is followed by its verdict.

**"A custom Skill needs a different integration than a pre-built one."** False. Skills from Anthropic and Skills that a developer uploads are called the same way. Each requires code execution, uses the same `container` structure and runs in the same execution environment. What differs is where the Skill comes from and how it is managed.

**"One endpoint can list both kinds of Skill."** True. The List Skills endpoint returns Anthropic Skills together with custom Skills. Setting its `source` parameter filters the results by origin.

**"A request can attach as many Skills as it likes."** False. The ceiling is 20 Skills for each Messages API request.

**"Because Skills are stable, they qualify for zero data retention."** False. The feature does have stable status on the API, but it is not eligible for zero data retention (ZDR). Skill data is kept according to the standard retention policy.

**"Skills are available outside the Claude API."** True, with conditions on one platform. Claude Platform on AWS, Claude Models on Google Cloud (Anthropic managed) and Microsoft Foundry all offer Skills as stable, as the Claude API does. On Microsoft Foundry, support is limited to Hosted on Anthropic deployments, and the endpoint that downloads a skill version, `GET /v1/skills/{skill_id}/versions/{version}/content`, is unsupported.